`MAX_TURNS` bounds how many requests Anthropic's example loop sends when it runs the beta browser toolset without the tool runner, in both Python and TypeScript. Its value is 10, and Python iterates with `for _ in range(MAX_TURNS):`. The cap is one of two exits. The other comes when Claude's response holds no `tool_use` block for the driver's toolset, which leaves the filtered list `calls` empty:

```python
if not calls:
    break
```